SEP-1024, a Final Model Context Protocol (MCP) proposal created 2025-07-22, lists arbitrary code execution among the threats it addresses. Attackers can embed harmful commands in MCP server configurations. The proposal requires clients with one-click local server setup to obtain explicit user consent before running an installation command, which prevents malicious commands from executing silently. The protection has a stated limit, called user override: a person may approve a malicious command despite the warning. SEP-1024 is a historical record, and the current MCP specification is authoritative.